**How do I check a tool name, and should I block names that aren't recognized?**

With the TypeScript Agent SDK's alpha constants (v0.3.301 or later), passing either of two tests confirms a name: `BUILTIN_TOOL_NAMES` includes it, or it is an earlier name that appears as a key in `LEGACY_TOOL_NAME_ALIASES`.

```typescript
import {
  BUILTIN_TOOL_NAMES,
  LEGACY_TOOL_NAME_ALIASES,
} from "@anthropic-ai/claude-agent-sdk";

const isConfirmed = (name: string) =>
  (BUILTIN_TOOL_NAMES as readonly string[]).includes(name) ||
  Object.hasOwn(LEGACY_TOOL_NAME_ALIASES, name);
```

Failing both tests doesn't prove that a name is wrong. `BUILTIN_TOOL_NAMES` leaves out MCP tools as well as some built-in tools, so blocking every unconfirmed name could turn away valid ones. Treat a `false` result as unconfirmed.